A junior developer on his first week at an online pet store wants to try the deployment step for the shopping agent but is afraid of publishing something by accident.

He can run it as is. In Anthropic's commerce-agents repository, `scripts/deploy_managed_agent.sh`, which deploys an agent to Managed Agents, does a dry run by default. It deploys only when `--live` is added. The script takes the agent directory as its argument, such as `shopping-agent/managed-agents/shopping-agent`:

```bash
scripts/deploy_managed_agent.sh shopping-agent/managed-agents/shopping-agent
```

The script reads `ANTHROPIC_API_KEY` and posts to `ANTHROPIC_API_URL`, which defaults to `https://api.anthropic.com`. When the team decides to deploy for real, the same command with `--live` added does it. For the merchant role, the agent files sit under `merchant-agent/managed-agents/`.